**How to switch a Sign in with Claude app to RS256**

Use this procedure when the library or service that verifies your ID tokens can't handle ES256. Sign in with Claude is in beta, so its behavior can change.

**Before you start.** Confirm that you hold the Admin role in your Claude Console organization. If your verifier can accept ES256 and RS256 together, configure it to do so first, because the change is not instant.

**Steps**

1. Go to the OAuth apps page at `https://platform.claude.com/customers/oauth-apps` and open your app.
2. Select the **Settings** tab.
3. Change **ID token signing algorithm** to **RS256**.
4. Click **Save changes**.

**The transition window.** Allow up to 2 minutes for the new algorithm to take effect. A token issued in that period may be signed with either ES256 or RS256. If your library accepts a single algorithm, it might turn away a sign-in until the window closes.

**What is affected.** ID tokens from sign-ins and ID tokens from refreshes both follow the new algorithm. The `sub` claim in the ID token stays the same, and existing refresh tokens are not revoked.

**What cannot replace this step.** Setting RS256 in your own library does not make Anthropic sign with RS256. A library option only defines which tokens that library accepts, and the Console setting alone changes the signature.

**Reverting.** Return to the same **Settings** tab and set **ID token signing algorithm** to **ES256**.